**Anthropic's Support team and older Claude API invoices**

Anthropic's Support team helps customers access older Claude API receipts and invoices that aren't available in the Console. Users with the Admin or Billing role can normally view or download invoices themselves from Invoice history in the Console. Support is the route to take when the older receipt or invoice they need can't be found in that list.